Three Anthropic organizations belong to one real-estate marketplace: listings, agent tools and internal analytics. All are linked to the same profile at portal.anthropic.com. The analytics admin accepts a beta's terms for Claude Platform on AWS, and soon the listings team notices that activity is being recorded for their organization as well.

This is expected. Accepting the terms for Enterprise Frontier Safeguards (EFS, in beta) turns on the Compliance API, which starts recording activity. The change covers the accepting organization and every other eligible organization linked to the same Verification Portal profile. An organization that gets linked to the profile after acceptance can receive the Compliance API too.

Before clicking **Accept terms**, an admin should check which organizations share the profile and tell their owners. Getting access doesn't turn EFS on for any workspace; that is a separate step.